A document-processing service has outgrown the Claude API limits that came with its organization's usage tier, the automatically assigned level that sets the monthly spend cap and the per-minute request and token caps. The team can first view its current values on the Claude Console's Rate limits and Spend limits pages. If those values fall short of the workload, the organization can request higher limits.